A game studio generates long lore books for a fantasy world from a Go backend. The developer heard that requests stop at ten minutes and has begun designing a way to split every streamed book into small pieces.

The defaults in the Anthropic Go SDK don't force that split. Two limits apply, and each is measured per attempt at a request. A non-streaming Messages request attempt times out after 10 minutes. Separately, for every request to the Claude API, the default HTTP client waits no more than 10 minutes for the response headers.

The total duration of a stream is capped by neither one, so a lore book streamed through `client.Messages.NewStreaming()` is not cut off by them at the ten-minute mark. If the studio does want a ceiling on an entire call, it passes a context that has a timeout.